**Q: External content stopped flowing into our Claude chats. Is there an event that would show whether someone disconnected or reconfigured the thing that syncs it?**

Yes. That connection is called a sync source, something connected for syncing external content into Claude chats, and the Claude Compliance API has three activity types for it. `claude_chat_sync_source_deleted` means a sync source was disconnected from Claude chats, `claude_chat_sync_source_updated` means its configuration was updated, and `claude_chat_sync_source_created` means one was connected. For your question, start with the first two:

```
GET /v1/compliance/activities?activity_types[]=claude_chat_sync_source_deleted&activity_types[]=claude_chat_sync_source_updated
```